# Worked example: three Security posture controls and their results

This example follows three controls on the Security posture page in claude.ai Organization settings. A control is a security setting or practice that Anthropic recommends. Each one receives a result of `passed`, `failed`, `not_attested`, or `descriptive`. An attestation, which appears in several steps, is a person's recorded statement about a control.

**`sso_enabled`, an automatic control.** Suppose that no attestation is in effect. The result comes from an automatic check of the current value against the recommended value: a match gives `passed`, and a miss gives `failed`. Now suppose that the check fails and someone attests the control as Completed. The Compliance API endpoint for current results still reports `failed` in its response for that combination.

**`oauth_conditional_access`, a manual control.** Anthropic cannot read the setting behind a manual control, for instance because another vendor's console holds it, so a person has to decide the result. With no attestation in effect, the result is `not_attested`. An attestation of Completed or Accepted risk makes it `passed` while in effect. An attestation of `control_failed` makes it `failed`.

**`allowed_invite_domains`, an information-only control.** It has no recommended value to compare against, so Security posture reports it without rating it. The result is `descriptive`. An information-only control remains `descriptive` even when attested.

Seeing `descriptive` on some other control would not establish that the control is information-only. The same result also goes to controls that do not apply and to controls that could not be read.